An organization can receive 429 errors from the Claude API while its traffic sits below its input tokens per minute (ITPM) and output tokens per minute (OTPM) rate limits. One possible cause is the speed of growth. If token usage on a model jumped sharply, or a burst of requests arrived within a few seconds, the API can reject requests for growing too fast. The mechanism behind these rejections is called a ramp limit, a cap on the pace at which an organization's token usage on a model increases.